To attach the same `_meta` values to each request that the MCP Inspector sends to a server, put them, as any JSON, in the `metadata` field of that server's catalog entry. HTTP headers for SSE or Streamable HTTP servers are a separate matter with a caution attached. The Inspector keeps OAuth tokens and stdio `env` values in a secret store, but header values stay verbatim in `mcp.json`, credentials included. Those go in the flat `headers` object, such as `"headers": { "X-Tenant": "acme" }`.